One or two effort notches is as far right as a Claude cost search goes along a tier's row once a passing cell, the incumbent, has set a cost c* to beat. The limit exists because more effort only weakly predicts better eval quality. Such steps must also land on cells projected below c*. The rightward move itself is triggered by a miss of the quality floor, which is taken to mean that lower tiers would miss at that same effort, a presumption called tier monotonicity. Together these form the fail rule of the model × effort walk.